**Q: I came across Legora on the Claude Marketplace. What sort of product is it?**

Legora is listed on the Claude Marketplace as a legal work platform, with the label "Powered by Claude." The headline of its listing reads "Run matters end to end, across jurisdictions and languages." In other words, the listing presents Legora as a place where users carry a legal matter from start to finish, including matters that span more than one jurisdiction or more than one language. That description is the provider's: the listing notes that providers are responsible for their own product descriptions and content.